**Paging forward and backward through API keys**

To read page after page of an organization's API keys with the Claude API, call List API Keys (`GET /v1/organizations/api_keys`) and check whether more results remain in the direction you requested, which the boolean `has_more` reports. Going forward means copying the final ID of the current page, `last_id`, into `after_id`. Going backward means copying the opening ID, `first_id`, into `before_id`.

```bash
# FIRST_ID holds first_id from the current page
curl "https://api.anthropic.com/v1/organizations/api_keys?before_id=$FIRST_ID" \
    -H 'anthropic-version: 2026-10-21' \
    -H "Authorization: Bearer $ANTHROPIC_API_KEY"
```